**`encryptedToken` in Zoom URL validation**

`encryptedToken` is the field that a webhook endpoint returns to pass URL validation, Zoom's check of an endpoint during setup. Its value is an HMAC-SHA256 of `payload.plainToken`, the token in Zoom's validation request, keyed with the webhook secret token and encoded as hex. The JSON response also includes the original `plainToken`. The partner-built Zoom plugin for Claude shows both steps in Node.js:

```javascript
const hashForValidation = crypto
  .createHmac('sha256', WEBHOOK_SECRET_TOKEN)
  .update(payload.plainToken)
  .digest('hex');

return res.json({
  plainToken: payload.plainToken,
  encryptedToken: hashForValidation
});
```